**Don't answer a rejected bucket with a replacement**

Setting up a second Google Cloud Storage bucket looks like a quick way around a rejection, but in Enterprise Frontier Safeguards (EFS, in beta) your Anthropic account team should hear from you first. This holds whichever way you tried to put the bucket to use. In the Claude Console the rejection is a refusal on save. In the Admin API it is the attach error `storage_verification_failed`, where `error.details.failed_checks` also tells you what to do.